A maintenance director has several possible AI projects and must argue for one to go first. TAMKO Building Products ranked its own options by money and put reliability at the top, ahead of inventory, R&D and pricing. The reason, according to CEO David Humphreys in his interview with Anthropic, is that every point of uptime on one of TAMKO's roofing lines is worth about a million dollars a year when the company is sold out. That condition matters, since the figure is tied to being sold out. TAMKO reported gaining five points of uptime across its roofing lines in twelve months. Humphreys said it did so without extraordinary capital spending or a meaningful change in maintenance staffing.